**Renaming a workspace when signed in as Developer (Claude Platform on AWS)**

Changing a workspace's name, adding a new workspace, or archiving one from within the Claude Console requires the Admin role on Claude Platform on AWS, so the Developer role is not enough on the Claude Console **Workspaces** page. That page is one of three routes for these changes. The other two are the **Workspaces** page in the AWS Console and the workspace endpoints of the Admin API.